**Letting members sign in to an admin-configured MCP server in the Claude Office add-in**

An MCP server added through the Enterprise Admin Console may answer the Claude for M365 add-in with `401` because the add-in connected without a user sign-in. On third-party platform deployments, start by confirming that the server still accepts what is entered under "Headers". Where a credential is required, members can sign in themselves, provided that the server satisfies the add-in's OAuth sign-in requirements. The option that turns this on is "Auto-register (dynamic client registration)", chosen under "OAuth".